No vendor can tell a business what a piece of work would have cost it without AI, because that figure, counted in resources, time, or a project never attempted, depends on the business itself. A separate question is whether a task is hard (it needs judgment and reasoning) or merely large (lots of straightforward work), and choosing a model that fits the work addresses it. Both questions are proposed by Anthropic in "A guide to cost visibility and control in Claude," dated August 2026.